**A filter, firewall, or proxy resets the connection to Claude for Government**

A web filter, a firewall, or a proxy can cut off a browser's connection to Claude for Government or to its sign-in page, and the device doing so may sit on either the agency's network or the Claude for Government side. Try the address in a second browser on the same machine first; success there means the first browser's DNS and proxy settings need review. Chrome reports this failure as `ERR_CONNECTION_RESET`, while Firefox displays "Secure Connection Failed" with the code `PR_CONNECT_RESET_ERROR`.